**A pairing session on giving a Managed Agents session an API key**

Priya was building an agent on Claude Managed Agents (beta) that calls a weather service over HTTP, and she asked Tomás where the service's key should go.

"Put it in a vault," Tomás said. "That's the resource where Anthropic manages credentials on our behalf."

Priya had assumed that vaults were meant for MCP servers alone. Tomás corrected her: a vault holds MCP credentials, and it also holds credentials of the `environment_variable` kind. Her weather service was an ordinary HTTP API, so the second kind was the relevant one.

"And when does the key get used?" she asked.

"At egress," he answered. "An `environment_variable` credential is substituted into the outbound request as it leaves."

The team already had a vault for this project, so Priya only had to add the secret to it. Tomás wrote down the CreateCredential call and the ListCredentials call that would confirm the result:

```
POST /v1/vaults/{vault_id}/credentials
GET  /v1/vaults/{vault_id}/credentials
```

She noticed that the two lines differ only in their verb. `POST` stores a new credential in the vault, and `GET` lists the credentials the vault contains.

Her last question was how the session would be linked to the stored key. Tomás pointed to the `vault_ids` parameter, which attaches vaults to a session. Priya added her vault's ID there, so that her session referred to the vault holding the weather service credential.